Imagine a software company built on Claude that wants to extend Enterprise Frontier Safeguards (EFS, currently in beta) to the customers of its product on Google Cloud. The regular setup for EFS on Google Cloud's Agent Platform is not the procedure for that case. A company offering EFS onward to its own customers follows a different set of instructions, the Google Cloud setup steps for platforms.